**Continue later** is available on every step of the Claude for Government organization setup wizard. Using it takes the organization owner out of the wizard. To return, the owner goes through the setup banner in the organization admin portal, the one reading **A few steps remain before your team can use Claude**, and clicks **Resume setup** whenever they are ready.